The Enterprise AI Transformation Guide for Life Sciences, Anthropic's playbook for AI in regulated science, has four numbered parts. Part 1 is "Lay the foundation," part 2 is "Launch a pilot," part 3 is "Scale impact" and part 4 is "Real results." The first three follow the stages of adopting AI, and the last reports before-and-after numbers from four organizations.